A maintainer of a configuration-file tool is reviewing a ported encoder and asks what to do where a function calls itself with values that have not been shaped for the target language's types. The toml 0.10.2 run in Anthropic's code-migration-kit-with-claude-code repository offers a recorded answer for one such spot. That run migrated the Python library toml to TypeScript, and its "skeptic round 1" audit examined the recursive `dump_sections` call at encoder.py:203. The audit found that this call passes raw list elements. Its prescription for the translation had two parts at that site: a cast, which tells the TypeScript compiler how to treat the value, and a `TODO(port)` marker, a comment that flags the spot as a porting concern. The notes require both together at the encoder.py:203 call.